`github.com/anthropics/anthropic-sdk-go/v2` should be at its latest version in any project that uses the session tool runner for Claude Managed Agents. The runner, created by `client.Beta.Sessions.Events.NewToolRunner`, is meant to run custom tool calls that are allowed. An older runner can run a call that was denied, which is the reason for using the latest Go SDK.

```bash
go get github.com/anthropics/anthropic-sdk-go/v2
```